The right information can be present in the tuned part of a Claude-powered app and still go unused because the model never gets to it. A related symptom is a review finding that recurs across several rounds of eval tuning. Another is one provider or language scoring low regardless of the feature being worked on. Any of these points at how the artifact is arranged. When a stalled `/claude-api hillclimb` loop sorts its remaining failures by root cause, these cases are labeled structural.